**Decision guide: which Analytics object answers the question?**

This guide matches questions about Claude Tag, Office Agent, and Chat and Cowork unified to objects in the Claude platform's organization Analytics API.

**Is the question about Claude Tag?** Use `AnalyticsClaudeTagMetrics`. It gives Claude Tag activity metrics for a single linked user on a given day.

**Is it about a connector in Office Agent?** Choose by scope. For a day's metrics broken out by Office product, the object is `AnalyticsConnectorOfficeMetrics`. For the metrics within one Office product, it is `AnalyticsConnectorOfficeProductMetrics`. Both describe a single connector on a given day.

**Is it about a user in Chat and Cowork unified?** `AnalyticsChatCoworkUnifiedMetrics` covers one user on one day, with chat activity under `chat` and Cowork session activity under `sessions`. When only one kind of activity matters, `AnalyticsChatCoworkUnifiedChatMetrics` describes chat activity and `AnalyticsChatCoworkUnifiedSessionsMetrics` describes Cowork session activity. Both concern activity recorded while members had Chat and Cowork unified turned on.

**Is it about a connector in Chat and Cowork unified?** Look to `AnalyticsConnectorChatCoworkUnifiedMetrics`, which covers a connector's use on one day. Use in chat conversations sits under `chat`, and use in Cowork sessions sits under `sessions`. The narrower objects are `AnalyticsConnectorChatCoworkUnifiedChatMetrics` for chat conversations and `AnalyticsConnectorChatCoworkUnifiedSessionsMetrics` for Cowork sessions, each limited to use recorded while members had Chat and Cowork unified turned on.